`--from-file=connect-token=/dev/stdin` lets `kubectl create secret generic` take a connect token from a pipe. On a Helm install of a Claude Enterprise MCP tunnel where you create the Secret yourself, the replacement token goes into a new Secret in the `mcp-tunnel` namespace (use your install name if it differs):

```bash
(
  printf 'Connect token: '; read -rs TOKEN; echo
  [ -n "$TOKEN" ] && printf %s "$TOKEN" |
    kubectl -n mcp-tunnel create secret generic "tunnel-connect-$(date +%Y%m%d%H%M)" \
      --from-file=connect-token=/dev/stdin
)
```

`read -rs TOKEN` collects the token, and `[ -n "$TOKEN" ]` prevents creation when it is empty. The name is `tunnel-connect-` plus a timestamp, which `kubectl` prints.